Faster resolution of customer requests and better risk management are the gains one Turkish bank said it sees potential for from Claude running on AWS in its own data centers. Banks in Türkiye, it noted, face strict local rules on where systems and data must reside, and it views AWS AI Factories as an important chance to build the sovereign infrastructure it needs there. The bank is Akbank, quoted in Anthropic's announcement of Claude via AWS AI Factories.